**Image rebuild versus CDK deploy in riv2025-long-horizon-coding-agent-demo**

Anthropic's archived `riv2025-long-horizon-coding-agent-demo` sorts changes by what they need in order to take effect. Edits to `prompts/` (the BUILD_PLAN and system_prompt files), `claude_code.py`, `bedrock_entrypoint.py`, `src/*.py` (such as git_operations and github_integration) or `frontend-scaffold-template/` require a Docker image rebuild and no CDK deploy. Edits to `infrastructure/lib/claude-code-stack.ts`, the CDK stack definition, are the reverse case: they require a CDK deploy and no image rebuild.